What does a meditation app's C# backend hand over when it wants Claude to stream a short verse for the daily splash screen? The developer has only the prompt text and needs to know how to package it with the model choice and the length limit.

`client.Messages.CreateStreaming` in the Claude API C# SDK accepts a `MessageCreateParams` object that describes the request:

```csharp
var parameters = new MessageCreateParams
{
    Model = "claude-opus-5-6",
    MaxTokens = 64000,
    Messages = [new UserMessageParam { Content = "Write a haiku" }]
};

Message message = await client.Messages.CreateStreaming(parameters).Aggregate();
```

`Model` names the model, here `claude-opus-5-6`. `MaxTokens` is set to 64000 in this example, and `Messages` holds a single `UserMessageParam` whose `Content` is the prompt. The last line streams the request and returns the final `Message`. Going over the stream once more would send a new request.